**Q: In every run I've logged, phases go one at a time, in listed order. A single `current_phase` variable should do, right?**

That matches today's behavior, but Claude Managed Agents (beta) doesn't promise it. At present the `phases` list on `workflow_run.created` holds all of a run's phases, and they run sequentially, in order, each at most once. A durable client accepts an empty list, several phases open together, a started phase missing from the list, and listed phases that never start.

Track a collection of open phases instead of one variable. Match each `workflow_run.phase_ended` to its start with `phase_started_id`, never by position in the list or stream. Identify phases by `id`, because two phases may share a `name`.